**Reviewing a teammate's MCP tunnel deployment (Claude Enterprise). The domain has a typo. Permanent?**

It can be fixed. When you set up an MCP tunnel in Claude Enterprise, setup stores the domain and ID values, and a wrong domain or ID that setup stored can be corrected afterward. The same holds whether the mistake is in the domain, as in your case, or in an ID.

The thing to correct is the stored value itself, the one that setup recorded. Here "setup" refers to `setup`, the tunnel stack's setup component, which connects to `api.anthropic.com` over TCP 443 on each run with a setup token. While you're reviewing, look over the ID too, since it's stored in the same way.